**Q: So I work in a pretty skinny terminal window most days. What happens to the Blast Radius report when there's no room for a side panel?**

You still get the report, in a different place. A pane needs room, and Claude Code doesn't place a mod's pane in a narrow terminal. The Blast Radius mod, which holds risky shell commands and shows what they would change, checks `isPlaced` to find out whether its pane was placed. If it wasn't, the mod draws the same report in the `AbovePrompt` band, the area above the prompt.

The README says the side pane needs a terminal about 144 columns wide or more, and its demo shows `git reset --hard` reported in the band of a 120-column terminal.